`created_by` settles ownership of both plugins and versions when you check for a stored upload in the Claude Platform Plugins API. The object is yours if the field is an `api_actor` whose `api_key_id` is that of your key. You can learn the ID by reading it on an earlier upload made with the same key. If you do not know it, or several runs use the key, compare the version's `release_notes` too.